**Deleting a Skill and every one of its versions in one Ruby call**

Before 2026-08-27, a Skill that still had a version could not be removed through the beta Skills resource of Anthropic's Ruby SDK, because the request was refused. That refusal ended with release 1.67.0, so code that relied on it should expect the Skill and all its versions to go at once. The method that does this is `client.beta.skills.delete`. References to the old result class, `Anthropic::Models::Beta::SkillDeleteResponse`, need to become `Anthropic::Beta::BetaDeletedSkill`.

```ruby
# 1.67.0 and later: the Skill's versions are deleted as well
client.beta.skills.delete(skill_id)
```